**Parsing the list of a workspace's service accounts**

Code that reads a workspace's service account members from the Claude API handles two top-level values: an array of memberships and a pagination cursor that may be null. The array is `data`, and each element is a `ServiceAccountWorkspaceMember`. The cursor is `next_page`, typed as a string or null. Together they make up the object returned by the List Service Account Workspace Members endpoint, `GET /v1/organizations/workspaces/{workspace_id}/service_accounts`.